**Four mistaken beliefs about custom tool loops in Claude Managed Agents**

A custom tool in Claude Managed Agents runs in the developer's own client, which watches for `agent.custom_tool_use` events and replies. The TypeScript SDK (`client.beta.sessions`) supports two patterns: a short basic streaming loop, and a longer reference loop.

**"The basic loop is enough for production if it passes a demo."** For a client that real users depend on, two conditions call for the reference loop, and either one is sufficient: a call can need approval, or a call can last more than 325 seconds.

**"Tool calls are always handled in turn."** The basic loop awaits each tool inside its `for await` over the stream. The reference loop works on pending calls side by side, so a quick lookup is answered while a slow build or an unanswered prompt is still waiting.

**"A failed send ends the run."** That holds for the basic loop, which stops when `events.send` fails. The reference loop retries, waiting 10 seconds between attempts. It has exceptions: a 401 or 403 is thrown, and a status under 500 other than 408, 409 or 429 causes the event to be dropped, since a retry cannot change the answer.

**"Startup order carries over between them."** The orders are opposite. With the basic loop, `events.stream` is opened and then the `user.message` is sent. With the reference loop, the `user.message` is sent and then the loop is started.